**Q: I've administered Automox for years. Which tool names should I look for in the Claude integration for policy and patch work?**

Among the 133 MCP tools of the official Automox MCP server, a Claude Desktop Extension, the Claude marketplace listing shows these for policies and patches:

```
apply_policy_changes
clone_policy
delete_policy
create_policy_window
check_window_active
assign_policies_to_saved_search
decide_patch_approval
apply_remediation_actions
```

The first three concern policies themselves, `create_policy_window` and `check_window_active` concern windows, and `assign_policies_to_saved_search` links policies with saved searches. For patch approval and remediation there are `decide_patch_approval` and `apply_remediation_actions`. Policies and patches are two of the server's 18 domains, and you work with them by asking Claude in natural language.